On a Team or Enterprise plan, a member may select a Claude Science result in Claude and get text where an interactive viewer was expected. The step to take is to contact an Owner, who can check an organization setting. The Owner opens https://claude.ai/admin-settings/artifacts, which is **Organization settings > Artifacts**, and verifies that **Artifacts** is turned on.